**Two lists that look alike: preserved thinking models and the good-standing rule**

Developers who resend thinking blocks, the reasoning that Claude returned in earlier turns, meet two nearly identical lists of models. The lists answer different questions.

**List one: which models have preserved thinking?** Preserved thinking determines which returned blocks a model can use. On the Claude API, nine models have it, and the nine are the same for the Messages API and Managed Agents.

**List two: whose requests can lose a block because of account standing?** When a request carries a thinking block that another account produced, and that account is no longer in good standing, the API can drop the block. The request does not fail for that reason. The model replies without the reasoning that the block held.

| Family | Preserved thinking on the Claude API | Good-standing rule applies to requests |
| --- | --- | --- |
| Claude Fable | 5.2, 5.1 | Claude Fable models |
| Claude Mythos | 5.2, 5.1 | Claude Mythos models |
| Claude Opus | 5.6, 5.5 | 5.6, 5.5, 5 |
| Claude Sonnet | 5.6, 5.5 | 5.6, 5.5 |
| Claude Haiku | 5.5 | 5.5 |

Claude Opus 5 is the case to memorize. It is not among the models with preserved thinking, yet a request sent to it can still have such a block dropped. A router that uses "has preserved thinking" as its test for "can lose a block over account standing" would classify Claude Opus 5 wrongly.

Two details bound the second rule. It concerns blocks that a different account produced, and on the Claude API your account is your organization. It is also stated in terms of the model that receives the request.